**Feature categories after enabling HIPAA on Claude Enterprise**

Enabling HIPAA on a Claude Enterprise plan does not place every feature under the Business Associate Agreement (BAA). Each feature falls into one of three categories: covered by the BAA, available but not covered, or disabled. Protected health information (PHI) should be processed only through covered features. Administrators therefore need to know the category of each feature and configure the workspace accordingly.